Getting from a Zoom meeting to processed media takes six stages for an invisible bot. Something triggers Real-Time Media Streams (RTMS), the `meeting.rtms_started` webhook arrives, and a signaling WebSocket is opened with an HMAC handshake. After that come the media WebSocket connection with its stream subscriptions, the processing of media data, and finally connection monitoring while the stream runs. This sequence is labelled "RTMS BOT FLOW" in the RTMS bot guide of the partner-built Zoom plugin, found in Anthropic's knowledge-work-plugins repository.